`POST /v1/organizations/users/{user_id}/sign_out`, the Admin API's beta member sign-out for Claude Enterprise, leaves OAuth tokens for other organizations working. To end those, send the request in each organization, using that organization's own key. The person's `id` is the same in every organization, so the path value can be reused. OAuth tokens issued to the person's account and not to an organization also keep working, and this request can't end them.